MethodSeal is a plugin listed in the Claude marketplace. It lets a user pre-register a methodology, meaning that the method is recorded in advance, and then hash-seal it. After sealing, a pre-tool-use hook, which is a check that runs before a tool call, blocks any edit to the frozen files. The block has one exception: an edit is allowed when the change has been logged in the open first.